Any count under its minimum means stopping and adding content before an initiation report goes out. The counts are written into blanks: the Word report's pages (must be 30-50), charts (must be 25-35), tables (must be 12-20) and words (must be 10,000-15,000), then the Excel model's tabs (should be 15+) and its historical and projected years. This closing step, called Actual Count Verification, ends the quality checklist of the initiating-coverage skill in the equity-research plugin of the anthropics/financial-services GitHub repository.